**Any free credits for trying Claude Security? How much, and until when?**

Yes. With the October 21, 2026 release of Claude Security, Anthropic's vulnerability-scanning product, the company offered organizations $25,000 in free usage credits each month, for two months. The offer has an end date: it applies to usage through December 31, 2026. Anthropic placed the full terms of the offer in its Help Center. The release that came with these credits was made available in public beta for Claude Enterprise customers.